Debugging a conversation that seems to have lost its earlier reasoning, even though no call returned an error, can begin with two questions. Did the request come from an account unrelated to the one that generated the reasoning? Was the request addressed to Claude Haiku 4.5 after turns on Claude Haiku 5.5? A yes to either explains it. The Messages API discards Claude Haiku 5.5 thinking blocks, without raising an error, when an unlinked account submits them and when Claude Haiku 4.5 is the recipient.